However many threads a coordinator spawns, the client of a Claude Managed Agents (beta) multiagent agent creates a single session and reads a single stream. That session can be given the coordinator's ID, the ID of an existing environment, enabled async tools and a spending cap written in cents ($25.00 in this example). The Python SDK method is `client.beta.sessions.create`, and it sends the `managed-agents-2026-04-01` beta header automatically, with no extra header for multiagent.

```python
session = client.beta.sessions.create(
    agent=agent.id,
    environment_id=env.id,
    async_tools={"type": "enabled"},
    budget={"type": "limit",
            "max_list_cost": {"amount": "2500", "currency": "USD"}},
)
```